A travel-planning assistant depends on prompts tuned over months. One keeps itineraries brief, one says when to search for flights, and another hands research to helper agents. Its developer, Sofia, knows how to update API calls for a newer Claude model but has no list of prompts to recheck.

The `migrate` subcommand of the `claude-api` skill in Claude Code includes prompt-behavior tuning. It flags prompts that might behave differently on the target model, in four categories: length control, tool triggering, subagents, and instruction following. Her brevity prompt, flight-search prompt and helper-agent prompt match the first three.

She runs:

```text
/claude-api migrate this project to the latest Claude Opus model
```

A flag means a prompt might behave differently, so Sofia tests those prompts. Length-control prompts also typically appear on the checklist that closes the migration.